**What Claude Sheets is**

Claude Sheets is a spreadsheet that lives inside Claude. A person asks for a tracker, a budget, or a model, and Claude produces a working sheet. The requester, their teammates, and Claude then edit the same cells, and when several people are in the sheet they all work at the same time. Each sheet is an artifact, and every one you create is saved in the Artifacts tab.

The product is in beta on the Pro, Max, Ultra, Team, and Enterprise plans. Team plans have it on by default. Enterprise plans have it off until it is enabled in Organization settings > Artifacts. The beta covers common spreadsheet work, and one sheet can hold over 500,000 filled cells. Claude's work in a sheet counts toward the plan's usage limits, like the rest of your work with Claude.

Within a sheet, Claude can add tabs, write formulas that reach across tabs, apply formatting and conditional formatting, and insert dropdowns, checkboxes, and charts. Two behaviors make that work checkable. Formulas remain in the cells, so a reader can see how a number was calculated. Each of Claude's edits is also outlined as it lands, which shows what changed.

How a request is worded affects the result. A good request states what the sheet is for and what it should track. When the figures already exist, giving them to Claude means the sheet is built from your own data.